**My Electron app gets through Zoom Meeting SDK init just fine, but joining a meeting fails every time. I figured that once init passes, authentication is sorted and I can call join right away. Am I wrong?**

Yes, that assumption is worth dropping. The troubleshooting guide in the Zoom plugin for Claude (in Anthropic's knowledge-work-plugins repository) lists this exact symptom, and its first check is to verify that the auth callback succeeded before you attempt the join. Its second check is the input: validate the format of the meeting number and the passcode. The third applies to the start flow, where the guide says to confirm the role and the host-specific fields.